The IT administrator of a small law office has been asked by a developer for "the credentials" so that a background service can manage Zoom meetings, and he does not know where they come from. They come from a Server-to-Server OAuth app, the Zoom app type that needs no user interaction. The authentication-flows guide in the partner-built Zoom plugin, in Anthropic's knowledge-work-plugins repository, gives four setup steps:

1. Go to the Zoom App Marketplace (marketplace.zoom.us), choose **Develop**, then **Build App**.
2. Select **Server-to-Server OAuth**.
3. Note the **Account ID**, **Client ID** and **Client Secret**.
4. Add the required scopes, which are the permissions the app holds, for example `meeting:write:admin` and `user:read:admin`.

The three values from step 3 are what the developer needs, because the token request uses all of them.